# Decision Guide: Declaring Tools When Thinking Must Be Preserved

Claude API models with preserved thinking, such as Claude Fable 5.2 and Claude Mythos 5.2, check each returned `thinking` block against the `system` prompt, `tools` and messages that came before it. How the `tools` array is built therefore decides whether earlier reasoning survives. A deferred tool, below, is one marked `defer_loading: true`.

**Might the conversation use tools at any point?** Then the first request should already declare at least one non-deferred tool. Deferring every tool can get a 400 error.

**Is the tool set small and fixed?** Assemble the complete `tools` array before the first request and mark the tools that may not be ready with `defer_loading: true`. Save the array as it was sent and replay it on every request that follows.

**Is the catalogue large and mostly unused, or do tools connect later?** This case covers an MCP server, a plugin, or a permission granted mid-session. Omit each such tool from `tools` until it is available. On that turn, append it with `defer_loading: true` and announce it through a `tool_addition` block in an appended `role: "system"` message, which needs the beta `mid-conversation-tool-changes-2026-07-01`.

**Does the request include the tool search tool?** Search can find and call a deferred tool, so deferral does not keep an unready tool out of reach. Leave the tool out of `tools` altogether, then append it with `defer_loading: true` and a `tool_addition` block on the turn it becomes available.

**Why is the append allowed?** The API compares a prefix of the conversation, and a deferred tool that nothing has referenced yet lies outside that prefix. A regular, non-deferred tool has no such exemption and must never be appended mid-conversation.